Technical setup, launch, enablement, and scaling adoption are the four phases that an organization moves through when it rolls out Claude on the Enterprise plan. An admin who wants to see the whole path, from the technical work at the beginning to growing adoption at the end, can find this four-phase framework in the enterprise admin guide, available through Claude Academy.